"Protect against hidden instructions" is one of the guardrails that limit instructions in a non-promptable Claude Platform offering, an offering whose product enforces its limits. It addresses the fact that files, transcripts and web pages can carry instructions inside them. The builder follows Anthropic's guidance on indirect prompt injection and connects only those tools and data that the task needs.